**Sight Reading: an overview of the Claude plugin**

Sight Reading is a plugin listed in the Claude marketplace. Its name comes from sight-reading, the practice of playing a piece of music from the written page without having studied it first. The plugin creates new piano sight-reading exercises on demand, and it offers them at six levels that run from first lessons to intermediate.

The exercises are engraved, meaning that they are set in finished music notation. Each set comes as a PDF to print, and playback is provided so that the music can be heard as well as read.

The plugin is made up of two skills, each handling one kind of job:

- `piano-exercises` produces the sight-reading exercises.
- `piano-lesson-plan` produces lesson plans, and it does so for any piece.

Sight Reading therefore covers both newly written practice material and lesson planning. A lesson plan is not tied to the exercises that the plugin writes, since it can be made for whichever piece the student is learning.

The materials that Sight Reading generates carry an attribution. Both the PDFs and the pages show a credit to SightTune, along with a mention of SightTune's iPad app. A teacher who prints a sheet of exercises for a student will find that credit and mention in the PDF.